`budget`, `async_tools`, and `vault_ids` are three fields that a session create request can carry in Claude Managed Agents (beta). The first caps what the session can spend. The second turns on async tools, which let the agent keep working and respond to messages while its tool calls run. The third references a vault whose stored OAuth credentials serve MCP tools that require authentication. One restriction applies to `budget`: the create request is the only place to attach it, and a session created without one cannot gain one later.